**Blank eval template or interview in Claude Code**

A blank single-case template, rather than a guided interview, is what you get from eval setup in two situations: no terminal is attached, or you asked for it. Either way you must supply a case name. Asking for it means passing `--bare`, which creates empty `prompt.md` and `graders/criteria.md` files for that case. If you would prefer a failure over a template when the terminal is missing, pass `-i` or `--interactive`. Both flags belong to `claude plugin eval init`, in v2.1.269 and later.